A skeptical account executive said she would ignore any ranking of her customers that arrived as a bare number with no reasons attached. The territory scoring that Travis Bryant, Head of US Mid-Market GTM at Anthropic, ran with Claude Cowork produced both. After setting his rubrics, five dimensions for tech accounts and five for industries accounts, Bryant pointed Claude Cowork at the 4,000-account list. It ran overnight and scored each account one by one. According to Bryant, it drew on three inputs: deep web research, Salesforce data and BigQuery data. For every dimension it produced a numerical score and a written rationale. Those rationales later appeared in the dashboard where each account executive sees their accounts ranked by score.